**`web_fetch` in Claude Managed Agents fetches only URLs already seen**

The `web_fetch` tool in Claude Managed Agents retrieves only URLs that have already appeared in the session, a rule introduced on October 7, 2026. Qualifying places include the text of a user message, a `web_search` result, and a page that `web_fetch` returned earlier. The restriction reduces the risk of data exfiltration. When you want the agent to fetch a particular URL, send it in the text of a `user.message` event.